**How was 108,000 tokens per agreement derived?**

*I always divide characters by four to get tokens, which gives 75,000 for a 300,000-character lease. Anthropic's legal summarization guide says 108,000. Who's off?*

The guide's figure rests on a measurement. Its example summarization request, run on the sample sublease agreement, used about 105,000 input tokens on both Claude Opus 5.5 and Claude Haiku 5.5. That works out to about 1 token per 2.8 characters. Applying this rate to 300,000 characters produces the guide's estimate of 108,000 input tokens per agreement.

Dividing by four would undercount for a document like that sample. The 2.8 rate comes from one agreement on those two models, and token counts on Claude Opus 5.6 can differ from those on Claude Opus 5.5.